**Our organization has HIPAA readiness enabled. I told my manager that Claude Code transcripts stay in the Compliance API for 6 years. Was I right?**

That figure doesn't apply to you. Six years is the general default for local session transcripts, meaning transcripts of sessions on users' own machines. For an organization with HIPAA readiness enabled, Anthropic's Compliance API stores those transcripts for 30 days. The scope of capture is narrower too: it captures Cowork and Claude Code local sessions only. The corrected message for your manager is that Claude Code local sessions are captured, along with Cowork local sessions, and that the transcripts are kept for 30 days.